No repeat is needed for a Claude Enterprise MCP tunnel that has already failed its certificate and token check, even if you reach another instruction to verify tunnels. What comes after the check is a return to the step of the compromise response that called for it. Both rules close the procedure named **Check each tunnel**.